**Q: Wouldn't canva-creator finish faster if it generated all my posts at once?**

The skill rules that out. In Anthropic's small-business plugin, canva-creator fires one calendar row's candidates in parallel, and that row's exports in parallel, but it never parallelizes multiple rows. It also pauses 30 seconds between rows. With the default of 3 candidates, this caps each burst at 3 generations plus 3 exports per ~30 seconds, well under Canva's rate limit of 100 requests per minute. The skill describes one row at a time as the protection that keeps the owner from hitting quota mid-campaign.

Polling is paced as well. Claude is told to check job status every 3-5 seconds and no faster, because tighter intervals burn quota without speeding up completion.